**Q: I'm building a fitness assistant on the Claude API, and I'm worried that web search will feed it random blog posts about workouts. How do I steer it toward real research?**

Restrict where Claude searches. The built-in web search tool accepts an `allowed_domains` field, which is particularly useful when you want reliable, authoritative sources. For medical or exercise advice, limiting searches to PubMed's domain, nih.gov, gets you evidence-based information rather than random blog content. In Python:

```python
web_search_schema = {
    "type": "web_search_20250305",
    "name": "web_search",
    "max_uses": 5,
    "allowed_domains": ["nih.gov"]
}
```

Add this to the `tools` array of your API call, once your organization has enabled the Web Search tool at https://platform.claude.com/settings/capabilities.